**Every request fails after an upgrade**

A property listing site generates short apartment descriptions. On Claude Sonnet 5.5, the developer had turned the model's reasoning off with this Claude API setting:

```text
thinking: {"type": "between_tools"}
```

After she points the service at Claude Sonnet 5.6, each call returns a 400 error. The message begins:

```text
"thinking.type.between_tools" is not supported for this model.
```

The cause is that Claude Sonnet 5.6 runs every request with adaptive thinking and can't have thinking disabled. The `between_tools` value, which turns thinking off on Claude Sonnet 5.5, is rejected.

She fixes it by moving to adaptive thinking at `low` effort. She either removes the `thinking` field or replaces its value:

```text
thinking: {"type": "adaptive"}
```

She then updates the code that reads responses, because a Claude Sonnet 5.6 response can start with `thinking` blocks.